**Bold, consistent palettes in generated pages**

Dominant colors set off by sharp accents work better than a cautious palette spread evenly across the page, according to Anthropic's sample design prompt for Claude. That prompt asks for one cohesive aesthetic held together with CSS variables, and it suggests IDE themes and cultural aesthetics as inspiration. One scheme is flagged by name in its avoid list:

```text
- Clichéd color schemes (particularly purple gradients on white backgrounds)
```

Developers building web interfaces with Claude Opus 4.5 or Claude Opus 4.6 get these instructions by adding the `<frontend_aesthetics>` snippet to the system prompt.